Role-based access controls (RBAC) are how admins manage which tools users can access once a Claude Enterprise organization moves to the single usage-based Claude Enterprise seat. Seat tiers such as Standard and Premium no longer serve that purpose after the migration. Anthropic recommends that an organization needing to restrict specific users' access to tools like Claude Code or Cowork configure its RBAC policies before migrating.